# Controlling which models Claude Code may use

Administrators restrict models in Claude Code through managed settings. The `availableModels` setting lists the models that are allowed, and Claude Code 2.1.283 (September 25, 2026) added two settings that tighten it.

The first, `availableModelsMatch`, decides how strictly an entry is read. With the value `"exact"`, an `availableModels` entry allows only the model version it names. A newly released model therefore stays blocked until someone adds it to the list.

```json
{
  "availableModelsMatch": "exact"
}
```

The second, `deniedModels`, works from the opposite direction. It blocks specific models, and the block holds even when `availableModels` allows them. An organization that wants to approve each release in advance uses exact matching. One that wants to exclude particular models names them in `deniedModels`.

A label change in the same release can look like a model change, but it was not one. Where Opus already has a 1M context window, the Opus row of the `/model` picker and the name of the Default model dropped the text "(1M context)". The window itself stayed the same size.

Managed settings can also govern how people authenticate. When they require a sign-in through `forceLoginMethod` or `forceLoginOrgUUID`, Claude Code refuses to start if an API key, a token or `apiKeyHelper` is configured. Version 2.1.284 (September 28, 2026) made that refusal more useful by naming the credential in use, where it is set, and how to remove it.